Suppose a client sends a stop request to a Claude Managed Agents session, the request is accepted, and yet `GET /v1/sessions/{id}/events` shows no trace of it. That is the expected result when every thread was already paused at the session's budget cap (`stop_reason: budget_reached`). In that state the platform stores nothing for the request and changes nothing, so the `user.interrupt` event is simply accepted and ignored.